**My spreadsheet of Claude models has an "alias" column and a "full ID" column. The second one is nearly empty. Did I miss a bunch?**

A nearly empty column is correct. Among current Claude models, only Claude Haiku 4.5 has two exact model IDs: the alias `claude-haiku-4-5` and the full ID `claude-haiku-4-5-20251001`, which ends in a date. The alias is the one to use in Claude API requests.

For the other 17 current models, the alias is the only listed ID. Claude Opus 4.8 is simply `claude-opus-4-8`, and Claude Fable 5.1 is simply `claude-fable-5-1`. Leave those cells blank rather than filling them with dated strings of your own, since guessed or constructed IDs cause API errors.